`blockEtcWrites` is a sample `HookCallback` for the TypeScript Claude Agent SDK. It is written for `PreToolUse`, the hook event that fires before a tool call. The function casts `input` to `PreToolUseHookInput`, treats `tool_input` as `Record<string, unknown>`, and reads `file_path`. A path beginning with `/etc` produces a denial, a reason for the model and a message for the user. Every other call receives `{}`, so normal permissions apply.

```typescript
const blockEtcWrites: HookCallback = async (input, toolUseID, { signal }) => {
  const preInput = input as PreToolUseHookInput;
  const toolInput = preInput.tool_input as Record<string, unknown>;
  const filePath = toolInput?.file_path as string;

  if (filePath?.startsWith("/etc")) {
    return {
      systemMessage: "Remember: system directories like /etc are protected.",
      hookSpecificOutput: {
        hookEventName: preInput.hook_event_name,
        permissionDecision: "deny",
        permissionDecisionReason: "Writing to /etc is not allowed"
      }
    };
  }
  return {};
};
```